To cope with the volume of Slack channels and emails a marketer faces, Austin Lau of Anthropic gets a short report each morning. It gives him a TLDR, flagged emails grouped by type, summaries of channels, and any overnight product-related incidents that could have impacted marketing. Claude Cowork produces it at 6am through connections to his Gmail and Slack, going over unread mail and selected channels and sorting them into buckets. Lau calls the task his "daily briefing".